**Maven setup for the Claude Java SDK's client-side MCP helpers?**

Declare two dependencies: the core `anthropic-java` artifact and the `anthropic-java-mcp` add-on, both under `com.anthropic` and both at the same version.

```xml
<dependency>
    <groupId>com.anthropic</groupId>
    <artifactId>anthropic-java</artifactId>
    <version>3.27.0</version>
</dependency>
<dependency>
    <groupId>com.anthropic</groupId>
    <artifactId>anthropic-java-mcp</artifactId>
    <version>3.27.0</version>
</dependency>
```

The add-on supplements the Anthropic Java SDK's core library and does not replace it, since `anthropic-java` is what provides `AnthropicOkHttpClient`. Gradle users do the equivalent with `implementation("com.anthropic:anthropic-java:3.27.0")` plus `implementation("com.anthropic:anthropic-java-mcp:3.27.0")`. The MCP add-on has its own documented Java version requirement, so confirm it against your JDK.